Suppose a Messages API request sent through your Google Cloud project to Claude Models on Google Cloud (Anthropic managed) comes back with an error. Because the project lives in Google Cloud, opening a case with Google may seem natural, but Google Cloud Support is responsible for account, access, and billing matters. The API behind the request is run by Anthropic, and errors that the API returns are among the topics assigned to Anthropic Support, which is the team to contact.